**Q: Last time I asked Claude Code's `/claude-api` skill for help in my Rust project, it suggested cURL. I assumed that Rust just isn't covered. Has that changed?**

It has. Claude Code 2.1.352 (December 17, 2026) added Rust to the `/claude-api` skill. With that change, Claude in a Rust project uses the Anthropic SDK for Rust instead of suggesting cURL, which is the behavior that you saw earlier.

A later release extended the skill's Rust coverage with guides for batches and files in Rust. If you still get cURL suggestions in a Rust project, run `claude --version` and confirm that you have 2.1.352 or later.